The `ant` CLI worker for self-hosted Claude Managed Agents (beta) responds to SIGTERM and SIGINT with three actions of its own. It cancels any tool call in flight, posts the error result for that call, and marks the work item, the queue entry for the session, as `stopped`. Operators add no signal handling for this. They should still allow time for the shutdown to complete before any hard kill.